`client.Beta.Organization` is the entry point in the Anthropic Go SDK (anthropic-sdk-go) for several organization-level beta resources, among them `Academy`, `Connectors`, `ConnectorRequests`, `ConnectorRequestBlocks` and `TelemetryDestinations`. Each method on these five resources accepts a `context.Context` as its first argument and sends its request to a path that begins with `/v1/organizations/`. With `client` as the SDK client and `ctx` as the context, a call looks like this:

```go
var params anthropic.BetaOrganizationConnectorListParams
page, err := client.Beta.Organization.Connectors.List(ctx, params) // GET /v1/organizations/connectors
```